Not just any KMS key can take over default encryption on an Amazon S3 bucket used as customer-owned storage in Enterprise Frontier Safeguards (beta). For a setup with self-created IAM roles, the incoming key must meet the bucket-key requirements for creating the bucket and key with your own tooling. Once you have a key that qualifies, update the bucket's default encryption and name the key by its key ARN.